# Reply to a hardening scan: findings declined for one bucket

**Resource:** `acme-claude-retention`, a Google Cloud Storage bucket used as customer-owned storage for Enterprise Frontier Safeguards (beta). It was built by `customer-bucket-setup-gcs.tf`, the Terraform file from the Claude Console.

Our configuration scanner applied its general bucket advice here. We decline each finding, because altering what the file created can lose data or end Anthropic's access to the bucket.

**Finding 1: "Soft delete is off."** It stays off. Soft delete is one of five features that must not be enabled on this bucket. The others are a retention policy, object retention, a default hold and Requester Pays.

**Finding 2: "No retention policy is set."** Declined for the same reason. Substituting object retention or a default hold is equally disallowed.

**Finding 3: "Old object versions add cost; disable versioning or add an expiry rule."** Versioning remains on, and we add no lifecycle rule that deletes objects. The rules that the file defined are neither edited nor removed.

**Finding 4: "Point the bucket at the team's shared encryption key."** The bucket's default key may not be changed.

**Finding 5: "Destroy older key versions."** Disabling or destroying the key, or any of its versions, would make objects unreadable.

**Finding 6: "Remove the key's grant to Cloud Storage."** Removing it would also leave objects unreadable.

**Finding 7: "Labels and custom roles don't follow our naming scheme."** The file's labels, roles and grants stay exactly as created.

We ask the platform team to mark all seven findings as accepted for this bucket.